**Core message types in the Anthropic C# SDK**

A knitting-pattern explainer passes everything around as loose strings and dictionaries: who said what, which model to use, what came back. Typos keep slipping through, and its C# developer wants real types for a plain, non-beta conversation with Claude.

The Anthropic C# SDK supplies them in a single namespace:

```csharp
using Anthropic.Models.Messages;
```

That import brings in `Model`, `Speed`, `UserMessageParam`, `AssistantMessageParam`, `ContentBlock` and `TextBlock`. All are non-beta request and response types, used with `client.Messages.*`. The two `*MessageParam` types cover the knitter's turns and Claude's turns, and the block types cover message content.

`Speed` needs extra care. The name also exists as a beta-endpoint equivalent in `Anthropic.Models.Beta.Messages`. Code calling `client.Beta.Messages.*` uses that version, and code calling `client.Messages.*` uses the one in `Anthropic.Models.Messages`.